**"Cannot tell whether the resource exists": cause and remedy**

"Cannot tell whether the resource exists" is an example of the error that stops `terraform plan`, `terraform apply` and `terraform destroy` in the Anthropic Terraform provider. It appears when Terraform already manages service accounts, workspace service accounts or federation resources on the Claude API and the credential lacks `org:admin` access. State keeps the resources. Give the provider block that manages them a credential with `org:admin`, make sure its user or service account has the admin organization role, and repeat the command.